An operations engineer at a game studio wants the cloud sessions belonging to two projects, and his first attempt came back as a 400.

The Compliance API's `GET /v1/compliance/apps/sessions/remote` lists remote sessions (Cowork sessions that run in Anthropic-managed cloud environments), and its `project_ids[]` filter has several rules worth checking:

- It takes at most 10 project IDs.
- Each ID must belong to a project whose `is_coordinated` is true. Any other project's ID gives a 400.
- If the projects hold more than 5,000 sessions between them, the response is also a 400.
- It requires exactly one organization.
- It cannot be used together with `user_ids[]`.

```http
GET /v1/compliance/apps/sessions/remote?organization_ids[]=<ORG>&project_ids[]=<PROJECT_A>&project_ids[]=<PROJECT_B>
```

In his case one project's `is_coordinated` was not true, so he removed that ID from the request.